**Pull request comments: adding Claude to a Sorbet-checked Ruby app**

The change introduces the Anthropic Ruby SDK to a codebase checked by Sorbet, a static type checker for Ruby.

```ruby
anthropic = Anthropic::Client.new
file_metadata = anthropic.files.upload(file: $stdin)
message = anthropic.messages.create(
  max_tokens: 1024,
  messages: [{role: "user", content: "Hello, Claude"}],
  model: Anthropic::Model::CLAUDE_OPUS_5_6
)
message => {my_undocumented_property: extra}
```

**On the upload.** `$stdin` is a raw `IO` descriptor. The SDK takes it, but retries are disabled for that upload, since the descriptor might be a pipe, which cannot be rewound, and the library can't distinguish the two cases. Pass the contents, a `StringIO`, or a `Pathname`.

**On the message hash.** It runs, but a plain hash is not typesafe. The gem ships comprehensive RBI definitions (Sorbet's type declaration files) without depending on `sorbet-runtime`, so use `Anthropic::MessageParam`. To construct the whole request as one object, build `Anthropic::MessageCreateParams` and splat it with `**`.

**On the last line.** Parameter and response objects inherit from `Anthropic::Internal::Type::BaseModel`. Its pattern matching destructures known fields. A property that the SDK does not define is read with `obj[:prop]`, which covers every field.

Suggested revision:

```ruby
anthropic = Anthropic::Client.new
file_metadata = anthropic.files.upload(file: $stdin.read)

params = Anthropic::MessageCreateParams.new(
  max_tokens: 1024,
  messages: [Anthropic::MessageParam.new(role: "user", content: "Hello, Claude")],
  model: Anthropic::Model::CLAUDE_OPUS_5_6
)
message = anthropic.messages.create(**params)

message => {content: content}
extra = message[:my_undocumented_property]
```